`client.beta.sessions.create` in the Python SDK creates a Claude Managed Agents session, including for an agent built in the Claude Console. The `agent` parameter takes the agent ID and `environment_id` takes the environment ID, both copied from Console. This example also sets a `title`. Managed Agents is in beta.

```python
session = client.beta.sessions.create(
    agent="agent_01J8XkN5uT3vHpLqRfWdY2",
    environment_id="env_01K2mPsT7hNwR4jXuLvCqD8",
    title="My first session",
)
```